Three webhook tools, `get_webhook`, `delete_webhook` and `list_webhook_deliveries`, appear in the tool list of a Claude marketplace connector for phone numbers, messages and calls. Webhooks matter in that product because a user can drive calls with their own webhook endpoint instead of relying on the built-in AI. The connector that lists these tools is AgentPhone.